A company that calls Claude from many AWS accounts on Amazon Bedrock, or from many projects on Claude Models on Google Cloud (Google managed), has to link each one that sends user profile IDs (identifiers for its end customers) to the Anthropic organization holding those profiles. At some point it may be unable to add another, because the Verification Portal limits how many can be linked. The Anthropic account team is the contact for linking more.